A developer tuning a spreadsheet-formula helper on the Claude API is listing setups to test for speed. He wants to drop the larger Claude model and the higher effort levels without running them, assuming they will cost too much per request.

A measured latency search, which weighs many speed changes on an eval (a scored task set), does count both as paid levers, meaning changes that cost more. Their cost per task, however, is known only once they have run, so it can't be settled beforehand.

The search therefore includes them in its sweep of model, effort and thinking combinations. Each gets the quick first pass, a run over a subset of the tasks, and is judged on the cost measured there. The developer keeps these candidates on the list and compares their measured cost per task with the cost limit.